**Q: I've built several Claude API integrations but never a retrieval pipeline. What happens ahead of time, and what happens per question?**

Retrieval Augmented Generation (RAG) has two stages.

1. **Preprocessing.** Before any questions arrive, break the document into smaller chunks of text. A financial report could become six chunks, including Strategy Outlook, Balance Sheet and Market Data.
2. **Question time.** When a user asks something, find the chunks most relevant to that question. Build the prompt from the question plus those chunks only, and send it to Claude.

The rest of the document stays out of the prompt, which makes requests cheaper and faster. The second stage needs a search mechanism, and the selected chunks might still lack context that Claude needs for a full answer.